**Send earlier turns back exactly as they were**

Once a conversation with Claude Opus 5.6 contains a thinking block, the system prompt, tools, and messages that precede it need to go back to the Messages API untouched. Empty thinking blocks should travel along as well, because leaving one out can count against the request. Success on Claude Opus 5.5 is no guarantee, so review code for edits to earlier turns before switching. By default, a failed check produces a 400 error that reads "bound to a different conversation".